**Try it and read samples**

Whether Claude can score the outputs of your particular evaluation well cannot be settled in advance. The answer comes from an experiment: let Claude grade, look through a number of samples yourself, and decide from them if the task lends itself to being judged by a model. "Building evals", a Claude Cookbook recipe from March 3, 2024, calls this trial the only way to know if a model-based grader works for a given task.